**Q: When I type `@` plus a filename in Claude Code, it gets expanded automatically. I'd prefer that Claude just sees the path and opens the file itself. Possible?**

Claude Code v2.1.299 or later supports exactly that. Set the environment variable `CLAUDE_CODE_DISABLE_FILE_MENTIONS` to `1`, and Claude Code stops expanding `@` mentions of files and directories. Claude gets the mentioned paths along with a note to read them using its file tools.

```bash
export CLAUDE_CODE_DISABLE_FILE_MENTIONS=1
claude
```

Where you set it matters. The variable is ignored in project and local settings, so committing it to a project's settings won't apply it for you or your teammates. Exporting it in your shell before launching `claude` avoids that restriction.